**How lint and syntax errors from a JetBrains IDE reach Claude**

Lint warnings and syntax errors flagged by the inspections in PyCharm, IntelliJ IDEA or another supported JetBrains IDE are available to Claude in a Claude Code session. They aren't fetched automatically after a file changes, because finishing an edit doesn't cause Claude Code to request them from the plugin. Claude obtains them by calling a tool, and that tool is `getDiagnostics`.